Identify the organization type first when looking for the person who can switch on the Compliance API. If it is a standalone Claude Console organization, one with no parent, and it is eligible, ask an organization admin. If Centralized Management is in use, ask a parent organization owner. Otherwise in Claude Enterprise, the primary owner handles it, and that action covers all linked organizations together. Remaining organizations, such as those with Enterprise Frontier Safeguards, should consult the page titled Set up the Compliance API.